Two cofounders, Lena and Marcus, are arguing about how to release their Model Context Protocol (MCP) server. Lena wants to advertise only the hosted address, while Marcus wants to point everyone to the npm package. Neither can predict which route the apps that connect to their server would favor.

They do not have to decide on behalf of those apps. The MCP Registry, currently in preview, accepts a `server.json` that includes both `remotes`, for the hosted endpoint, and `packages`, for non-remote installation such as an npm package. The reason to include both properties is to let MCP host applications choose their preferred method of installation. Lena and Marcus put the URL under `remotes`, put the package under `packages`, and leave the choice to each host application. The hosted server must be publicly accessible at the URL they specify.